**The Desktop 3P section**

**Desktop 3P** is the section of **Organization settings** on claude.ai where administrators edit the configuration of Claude Desktop on third-party (3P) through the Enterprise Admin Console. Every field in the section sets one of the documented configuration keys. These are the same keys that every kind of 3P deployment is configured with. Not every key is editable there: the console can't set keys that Anthropic fills in from the organization's settings.